**I set up a second webhook endpoint for Claude Managed Agents and left my old signing key in place. Shouldn't that key work for both?**

It won't. In Managed Agents (beta), the signing secret belongs to the endpoint: a 32-byte value with a `whsec_` prefix, generated when that endpoint is created. A new endpoint gets a new secret, so a service taking deliveries from a replacement endpoint needs `ANTHROPIC_WEBHOOK_SIGNING_KEY` changed to the replacement's value.

Copy the secret at creation time, because it's displayed only once. Put it somewhere secure, then expose it to your handler through `ANTHROPIC_WEBHOOK_SIGNING_KEY`. You need it to verify that deliveries carry a valid signature, and the Python SDK's `anthropic.Anthropic()` client reads it from that environment variable.